The first hour of a portfolio manager's or deal partner's day goes to the positions and companies ranked highest in the morning brief (a single page compiled overnight and ordered by exposure), while Claude handles scenario questions within the analyst's model. Anthropic gives this as the outcome of its front-office use cases for portfolio management and deals in the guide "The AI Investment Firm."